**Briefing: Where Intercom Said It Was Taking Fin**

*Subject.* Fin is the AI customer service agent built by Intercom, a customer service software company, and it runs on Claude. This briefing summarizes the forward-looking positions recorded in the Claude customer case study on Intercom.

*Next step for the agent.* Intercom named autonomous handling of complex tasks as Fin's next frontier. Refund processing and account changes were the two examples. The case study framed this autonomy as a goal Intercom was working toward.

*Intended role for people.* Looking ahead, Intercom envisioned support teams becoming strategic operators. In that picture, human staff would have two jobs: enhancing the AI systems, and attending to the most complex needs that customers bring. This was stated as a vision for the future.

*How Intercom's leadership described the ambition.* Fergal Reid, Intercom's VP of AI, said of the company's approach, "We build product at the very boundary of what's possible." He also distinguished automation from quality, saying that with Claude, "we're not just automating customer service—we're elevating it to truly human quality." Both remarks are Reid's characterizations of his own company's work.

*How the points fit together.* The case study describes Intercom as reimagining, with Claude, the partnership between AI and human support teams. The plan for Fin to carry out refunds and account changes by itself covers the agent's side of that partnership, and the strategic-operator vision covers the human side.